A podcast network generates show notes with Claude and maintains two integrations: one model for flagship episodes that deserve careful treatment, and another for short daily clips where cost matters most. Keeping two sets of prompts in sync has become a chore.

The effort parameter on Claude Platform lets one model cover both jobs. Effort controls how many tokens Claude spends on a response, so thoroughness can be traded against token efficiency request by request. A higher level spends more tokens and buys more capability. A lower level gives up some capability in exchange for faster, cheaper responses.

In the Messages API the setting is `output_config.effort`. With Claude Opus 5.6 (`claude-opus-5-6`), which supports `low`, `medium`, `high`, `xhigh` and `max`, the network could send `output_config={"effort": "high"}` from Python for flagship episodes and `output_config={"effort": "low"}` for clips, provided its own tests show that quality holds at `low`.